**Timeline of Anthropic's retail demo with Claude Opus 5.5**

Anthropic described this demo project on November 12, 2026. The company in it is hypothetical.

**The situation.** A retail company's revenue growth had slowed over the past year, and leadership had four theories about the cause. An analyst held a folder with spreadsheets of sales by store, PDFs from the latest leadership off-site, and other files.

**The request.** With Claude Opus 5.5 at Medium effort, the prompt read, roughly: "Growth slowed a lot this year. Leadership has a couple of theories about why; they're in [my manager's] note. Everything I have is in the uploaded folder. Please test each of the four theories against the data and tell me which ones hold up." It did not tell Claude to think hard or assign files to theories.

**The analysis.** Opus 5.5 found that the data supported none of the four theories, though one could not be fully ruled out. It proposed an explanation that nobody had raised: new stores had opened too close to existing ones and were drawing sales away from them. A regression of the sales impact against that distance backed the finding.

**The document.** Opus 5.5 turned the analysis into a doc that held charts and interactive elements alongside text. One was a slider showing how sales change with the distance between a new store and an existing one. A teammate reviewed the doc at the same time.

**The slides.** The manager then asked Claude to turn the doc into board slides that opened with the answer.

**Sharing.** For teammates who don't use Claude, docs export to Word, PDF, or Google Docs, and decks export to PowerPoint, PDF, or Google Slides.